The sample `getMeetingDetails` function in the partner-built Zoom plugin's meeting-details-with-events guide (anthropics/knowledge-work-plugins) does not hand back the raw Zoom API response. It reads the meeting from `response.data` and builds an object with thirteen fields, each copied under its original name, covering identifiers, scheduling, host, joining information and settings.

```javascript
return {
  id: meeting.id,
  uuid: meeting.uuid,
  topic: meeting.topic,
  type: meeting.type,
  status: meeting.status,
  start_time: meeting.start_time,
  duration: meeting.duration,
  timezone: meeting.timezone,
  host_id: meeting.host_id,
  host_email: meeting.host_email,
  join_url: meeting.join_url,
  password: meeting.password,
  settings: meeting.settings
};
```